**No error, but the reasoning is gone**

During a gradual rollout, an engineering-design assistant sends each turn to either Claude Fable 5.2 or Claude Fable 5.1 depending on a feature flag, so one conversation can bounce between them. The logs show no failures, and the team assumes that the handoffs are clean.

Clean logs prove little here. Thinking blocks are the parts of a response that hold the model's reasoning, and most models can't read the ones that Claude Fable 5.2 produces. When a conversation switches back to Claude Fable 5.1, those blocks are dropped without an error, so the earlier reasoning doesn't carry over.

As part of migrating to Claude Fable 5.2, list every place where a router or fallback moves a conversation between models, and check which of those switches keep the reasoning before relying on them.